**Claude Code flags a wildcard `Bash` allow rule that I can't find in any of my own settings files. Can I get rid of the warning?**

Check whether the rule comes from managed settings. Run `/permissions`, select the rule, and read its details: `From enterprise managed settings` identifies a managed rule. The full text of the warning gives the same clue, because its parentheses read `managed policy settings` where a file path would otherwise appear.

If either label shows up, you can't clear the warning yourself. Forward it to whoever maintains your managed settings so that they can narrow the rule, for instance by changing `Bash(git * main)` to `Bash(git checkout main)`. Until they do, Claude Code keeps the rule and matches it as written.